**Fountain's plans for autonomous agents**

Fountain, a frontline workforce management platform, was developing fully autonomous hiring agents able to reason across systems and take action on behalf of HR teams, according to Anthropic's case study. Chief Product Officer Salim Jernite called Anthropic "a core partner in co-developing the next generation of our platform." He said that as Fountain continues building its agentic Frontline OS (operating system) and Copilot, Claude models will power the intelligence layer behind every agent, workflow and insight. The two companies aim to move from assistance to autonomy for the world's 2.7 billion frontline workers.